Documentation belongs in the workbook, while the Python that builds it stays short. A delivered Excel file is expected to have comments on cells with complex formulas or important assumptions, a recorded data source for hardcoded values, and notes on key calculations and model sections. The script, by contrast, should skip needless comments and print statements and avoid verbose variable names and redundant operations. Claude receives these instructions from the "Code Style Guidelines" of the xlsx skill, located in the excel-demo of the anthropics/claude-agent-sdk-demos repository.